Shirin administers Claude Code for a company whose managed settings force everyone to log in through a gateway. She is writing onboarding notes and wants to state correctly whether analytics are on during the stretch between launching the tool and signing in.

The answer shifted with Claude Code 2.1.251 (August 28, 2026). That release changed analytics to no longer turn off before sign-in solely because managed settings force gateway login. The same applied when managed settings cannot be read: that alone no longer switched analytics off before sign-in.

Two conditions kept analytics off. One was being signed in to the gateway, and the other was `DISABLE_TELEMETRY`. Shirin's notes therefore say that forced gateway login by itself doesn't disable analytics ahead of sign-in on 2.1.251, and that anyone who wants them off before signing in should set `DISABLE_TELEMETRY`.